**Comparison: AWS and GCP onboarding in the Eon plugin for Claude**

Onboarding, meaning the connection of cloud accounts to the Eon platform, is one of four areas that the Eon plugin covers. The plugin's Claude marketplace listing (claude.com/marketplace/plugins/eon) presents it as the Eon MCP server, which makes the Eon AI agent tools and skills available for multi-cloud backup, recovery, inventory, and onboarding. Two of its skills handle onboarding, one for AWS and one for GCP.

| | `aws-onboarding` | `gcp-onboarding` |
|---|---|---|
| What is connected | AWS source accounts | GCP cloud accounts |
| Review step | Viewing existing connections | Viewing existing connections |
| Setup step | Deploying the Eon CloudFormation stack to provision the IAM role | Preparing the GCP environment |
| Connection step | Registering the role | Connecting organizations, folders, or projects |

Both skills guide the user through the process, and both cover looking at the connections that already exist. They differ in how the link is made.

On the AWS side, the work centers on a role. The user deploys the Eon CloudFormation stack, that stack provisions the IAM role, and the role is then registered. On the GCP side, the listing describes the work in terms of the environment and the level being connected: the skill covers preparing the GCP environment and connecting organizations, folders, or projects.

A team with accounts in both clouds would use `aws-onboarding` for its AWS source accounts and `gcp-onboarding` for its GCP accounts.